**Q: A colleague told me Sourcegraph used Claude to keep an eye on how users feel about rival products. Did they really?**

Your colleague is right. According to Anthropic's case study, Sourcegraph created a competitor sentiment dashboard using Claude, and the dashboard tracks and compares user sentiment across competitors. The study lists simpler competitor sentiment analysis as one of the results of Sourcegraph's adoption of Claude for Work. Sourcegraph, a code intelligence company that builds code search and navigation tools for developers, incorporated Claude into this workflow alongside a second one, the weekly community feedback reports that Claude generated for the product team from various data sources.